`workflow_run_id` and `session_thread_id` answer different questions about threads in Claude Managed Agents (beta). The first says which workflow run (an execution of an agent-written program) a thread belongs to. It is on the thread and on the `session.thread_created` event that announces it, and it is `null` for threads outside a run. Java spells it `workflowRunId`, PHP `workflowRunID`, and C# and Go `WorkflowRunID`. The second identifies a single thread, which matters because threads of one run can have the same `agent_name`.